When `docker compose up` for self-hosted Claude Managed Agents halts and reports that a required variable is missing a value, the right remedy depends on whether the stack is new or being upgraded. The message in question reads `required variable CMA_PG_USER is missing a value`. Someone upgrading must not add the variable line, because a dedicated upgrade fix covers that case. For a fresh install, the solution is to put `CMA_PG_USER=cma_server` in `.env` and rerun:

```bash
docker compose up --build -d
```